Prompt writers who want to see how Anthropic itself instructs Claude Sonnet 5.6 in its chat products can read the actual text. On claude.ai and in the Claude apps, the model operates under background instructions, known as a system prompt, which Anthropic makes public. That text is published in the system prompts release notes on Claude Platform, where the page for this model has the address https://platform.claude.com/docs/en/release-notes/system-prompts/claude-sonnet-5-6.